**Q: I'd like an org chart in Claude Managed Agents: a director delegates to team leads, and each lead has its own workers. I figured nested rosters would at worst be flattened or ignored. Will it save?**

It won't. Multiagent sessions, a beta feature, allow one level of delegation, and the limit is enforced instead of being silently flattened. If the director's roster (its list of agents to delegate to) includes an agent that itself has `multiagent` set, the `agents.create()` or `agents.update()` call fails with a validation error. That applies whether the team lead uses the `multiagent_20261001` type or the older `coordinator` type.

Restructure the team as a single coordinator whose roster lists the workers directly, up to 20 unique agents, none with `multiagent` set.